The pptx skill in anthropics/skills, Anthropic's instructions to Claude for creating and editing PowerPoint decks, says to build a deck for how it will be used. A live deck gets narration and possibly discussion, whereas a pre-read, a deck read without a presenter, has to carry the whole narrative itself. The skill adds that an executive audience in a live meeting needs few words and highly visual slides, that detailed, word-heavy slides are sometimes right for subject-matter experts or for offline reading, and that analytical reports lean on charts and tables.